**`/feedback`, `/bug` and `/share` under an organization policy**

The Claude Code commands `/feedback`, `/bug` and `/share` all reply with the "is disabled by your organization's policy" message when your organization's policy doesn't allow product feedback from Claude Code. The message names whichever command you typed at the Claude Code prompt. For `/feedback`, the full form is:

```text
/feedback is disabled by your organization's policy. To report a bug, open an issue at https://github.com/anthropics/claude-code/issues. Issues are public, so leave out anything confidential.
```

Sometimes only the first sentence is shown.